Someone who runs a partner program and wants to manage it with Claude can find a plugin for that job in the Claude marketplace. The same plugin also opens access to the user's Partner Data Lake, so that both program management and partner data are reachable through Claude. Its name is EULER, and those two capabilities make up the headline description of its marketplace entry.